**We rotate keys at runtime. Can the C# Bedrock, Vertex or AWS clients pick up a new credential through `WithOptions` like the regular client?**

They can't. The Anthropic C# cloud platform clients (Bedrock, Bedrock Mantle, Foundry, Google Cloud, AWS and `AnthropicVertexClient`) settle how they authenticate at the moment you build them, and most of them use the `Authorization` header for it. In the releases of those packages that depend on v13 of `Anthropic`, the SDK version for API version `2026-10-21`, an `ApiKey` or `AuthToken` set through `WithOptions` is ignored and the client keeps its original credentials. To switch keys with `AnthropicAwsClient`, construct a new client and put the new key in `ApiKey` on `AwsClientOptions`.